Two failures in schema-constrained output from the Claude API share one fix. On models supporting structured outputs, including `claude-opus-5-6`, Claude might invent a value that the input never supplied, or omit an optional property although the input did supply it. To address both, leave the property in the schema's `required` list and, where the input might have nothing for it, allow `null`.